Priya is a first-year engineering student who knows what part she wants to build but keeps losing track of which Autodesk Fusion menu holds which tool. She wonders whether she can describe the shape in ordinary sentences instead.

Session-based modeling, a key feature of the Fusion MCP server, covers this case. The server connects Claude to a live Autodesk Fusion session, and through it users create, modify, and inspect 3D geometry, sketches, and features with natural language prompts. All three actions apply: Priya can ask Claude to create a sketch, later ask it to modify a feature, and also ask it to inspect the geometry already in her design.

The modeling takes place in her active Fusion session, so Fusion must be installed and running on her machine while she writes her prompts in Claude Desktop.